# How to deploy the Earnings Reviewer as a Claude Managed Agent

These steps apply to the `earnings-reviewer` template in Anthropic's `anthropics/financial-services` GitHub repository.

**Step 1: Open the template's directory.** Work from `managed-agent-cookbooks/earnings-reviewer`. This is the Managed Agent cookbook for `POST /v1/agents`; its source is shared with the Cowork plugin that is also named `earnings-reviewer`. The path to the deploy script in step 3 is relative to this directory.

**Step 2: Export three environment variables.** The template needs an Anthropic API key and one URL each for FactSet and Daloopa:

```bash
export ANTHROPIC_API_KEY=sk-ant-...
export FACTSET_MCP_URL=... DALOOPA_MCP_URL=...
```

FactSet and Daloopa are the template's two connectors, and both are read-only. They belong to the `model-updater` / Orchestrator tier, which holds the `Read`, `Grep`, `Glob` and `Agent` tools and does not touch untrusted documents.

**Step 3: Run the deploy script with the template's slug.**

```bash
../../scripts/deploy-managed-agent.sh earnings-reviewer
```

The repository's cookbook README describes this script as uploading skills, creating leaf workers, and calling `POST /v1/agents` with the resolved config.

**Step 4: Steer the agent.** The template's README points to `steering-examples.json` for steering events, the inputs that give the agent its task. The cookbook index lists this agent's event in the form `Process earnings: <ticker> <period>`.

**Step 5: Cover more than one company.** To work through a coverage list, fan out from your own orchestration layer. The README's guidance is one session per ticker.